No Sonnet model and no Haiku model: only one platform's list for changing Claude's effort level mid-conversation leaves out both families. It has three entries, Claude Opus 5.5, Claude Mythos 5.1 and Claude Fable 5.1, making it the shortest of all. The platform is Amazon Bedrock, and the feature is per-message effort, a Messages API beta. It should not be confused with Amazon Bedrock (`bedrock-runtime`), a separate listing with six models.